**I've always set a fixed token budget for Claude's thinking. After moving my PHP app to Claude Opus 4.7, I get a 400. What changed?**

The fixed-budget form no longer exists on that model. In the Anthropic PHP SDK it looks like `['type' => 'enabled', 'budgetTokens' => N]`, and its status depends on the model:

- **Removed, returns a 400:** Claude Fable and Claude Mythos 5, 5.1 and 5.2, Claude Opus 4.7 and later, and Claude Sonnet 5 and later.
- **Deprecated:** Claude Opus 4.6 and Claude Sonnet 4.6.

On all of these, switch to adaptive thinking, where the model decides when and how much to think:

```php
thinking: ['type' => 'adaptive'],
```